**Opening, filling and closing breakout rooms on iOS**

Running Zoom breakout rooms from an iOS app involves opening them, putting people in them and shutting them down. For the first step the Zoom plugin's breakout rooms reference uses `openAllRoomsCompletion:`, for the second `assignUser:toRoom:completion:`, and for the last `closeAllRoomsCompletion:`. These calls are made on the Zoom iOS Meeting SDK's admin helper, `MobileRTCBOAdmin`, stored as `boAdmin` in the example.

```objc
[boAdmin openAllRoomsCompletion:^(NSError *error) {
    if (!error) {
        NSLog(@"Rooms opened");
    }
}];

[boAdmin closeAllRoomsCompletion:^(NSError *error) {
    if (!error) {
        NSLog(@"Rooms closed");
    }
}];
```